Reviewing a Workload Identity Federation (WIF) rule that lets Google Cloud workloads reach the Claude API comes down to four questions. Does it name the service account by its complete numeric ID in `claims.sub`, with no `subject_prefix`? Does `claims.email` also require the account's address? Is `audience` set to precisely what the workload requests from the metadata server? On Google Kubernetes Engine (GKE), with tokens requested using `format=full`, does a `condition` restrict it to one project's nodes? Each answer tightens the same place in the Anthropic federation rule, its `match` block, which should be no broader than the use case needs.